**How do I get the typing effect in my terminal with the Anthropic Python SDK?**

*Right now `client.messages.create()` waits and then gives me everything at once. Do I have to learn all the streaming event names?*

No. Open a stream with `client.messages.stream()` in a `with` block and loop over `stream.text_stream`, which yields the text as it arrives:

```python
import anthropic

client = anthropic.Anthropic()

with client.messages.stream(
    model="claude-opus-5-6",
    messages=[{"role": "user", "content": "Hello"}],
    max_tokens=256,
) as stream:
    for text in stream.text_stream:
        print(text, end="", flush=True)
```

The request names the model (`claude-opus-5-6`), the `messages` and `max_tokens`. In the `print` call, `end=""` keeps the pieces from being split onto separate lines, and `flush=True` pushes each one to the terminal immediately. The SDK processes the underlying server-sent events, so this loop deals only with text.